One professor's old exams can show how subjects are weighted, which issue-spot traps recur, which types of hypo (hypothetical) the professor favors, and how policy is mixed with doctrine. The Law Student plugin, available in the Claude marketplace, includes a skill that looks for these patterns across past exams from the same professor and uses the analysis to forecast likely emphases. That skill is `exam-forecast`.